**Q: I always set `temperature` and `top_p` on my Messages calls in Python. Still fine on the 1.0 SDK?**

No. Anthropic Python SDK 1.0, released on August 20, 2026, removed `temperature`, `top_p`, and `top_k` from its Messages methods, so take them out of your calls when you upgrade.

They went as part of a cleanup of long-deprecated surface. The removals also included the legacy Text Completions API and the tool runner's client-side `compaction_control`; search your code for both. The interpreter requirement moved as well: 1.0 needed Python 3.10 or later. The v1 migration guide in the `anthropic-sdk-python` GitHub repository lists every change with before-and-after snippets.